**Troubleshooting Access to Claude Models on Google Cloud (Google managed)**

When calls to Claude Models on Google Cloud (Google managed), Google's Agent Platform offering of Claude, do not go through, work down the prerequisites below.

**Is the project ready, and is the tooling present?** The Google Cloud project must be one that can use Agent Platform. On a local development machine, verify that the gcloud CLI is installed as well.

**Does the caller have the right permission?** Look at the IAM roles of the identity that makes the request. One of them must include `aiplatform.endpoints.predict`. Granting Agent Platform User (`roles/aiplatform.user`) is one way to supply it.

**Is the caller an Anthropic SDK client?** SDK clients read Application Default Credentials. If those have not been set up, you might need to run:

```bash
gcloud auth application-default login
```

**Is the caller cURL?** A token is available from the following command:

```bash
gcloud auth print-access-token
```

It draws on the login of the gcloud CLI itself, so run `gcloud auth login` or `gcloud init` before asking for the token. The SDK path and the cURL path therefore have different setup commands, and it pays to check which one was actually run.

**Do Claude Opus 5.6 requests come back with a 403?** Inspect the project's data settings. Claude Opus 5.6 (`claude-opus-5-6`) answers with a 403 error on this offering unless the project has turned on data sharing or has zero data retention approved for that model.